When a person wants Claude to draw on specialized knowledge or follow a particular workflow, the feature to use is skills. The prerequisite is code execution, which must be turned on before skills work. Every one of these Claude plans includes the feature: Free, Pro, Max, Ultra, Team, and Enterprise. Claude Code users have skills too, and API users can reach them as a beta feature when they use the code execution tool.